**Q: If I archive the workspace our Linked billing app points at, I can just unarchive it when something goes wrong, can't I?**

No, archiving can't be undone. The app's default workspace is where requests made with customers' own access tokens run, and archiving it revokes every OAuth token that runs there. Once even one customer is linked, leave that workspace unarchived. To see which workspace this is, open your OAuth app in the Claude Console, go to the **Client authentication** tab, and look at **Default workspace for platform auth mode OAuth tokens** under the operator service account. Linked billing, which lets customers pay for Claude usage in your product through their own Claude organization, is in beta on the Claude API.